Two developers log in to the same build machine, and one asks whether they could simply use a single copy of a Claude Code plugin's configuration. The plugin-settings skill in the plugin-dev toolkit says no. It sets three expectations for settings files, the `.claude/plugin-name.local.md` files that hold per-project plugin configuration and state. They should be readable by the user only, they should not be committed to git, and they should not be shared between users. For the first point the skill names `chmod 600`, which would be applied like this:

```bash
chmod 600 .claude/my-plugin.local.md
```

For the git point, the same skill says to add `.claude/*.local.md` and `.claude/*.local.json` to `.gitignore`. Each developer keeps a separate settings file.